The value `["direct"]` for `allowed_callers` switches off dynamic filtering (code-based trimming of results) on `web_search_20260209` and later, so Claude calls the web search tool directly:

```json
{
  "type": "web_search_20260209",
  "name": "web_search",
  "allowed_callers": ["direct"]
}
```

The setting bears on data retention in the Claude API. Web search is eligible for Zero Data Retention (ZDR), with restrictions for Covered Models, but dynamic filtering is the reason these versions are not eligible by default for Legacy ZDR, EFS ZDR or HIPAA readiness.